A legal operations manager is writing a one-page cheat sheet for her team and needs the exact options accepted by the command that tracks subsidiary filing deadlines.

That command is `/entity-compliance`, from the corporate-legal plugin in Anthropic's anthropics/claude-for-legal repository. Its argument hint, the line that summarizes the accepted flags, reads:

```
[--init | --report [--days N] | --update [--from-report] | --sweep | --audit | --export [--format csv|table]]
```

Six main flags appear as alternatives: `--init`, `--report`, `--update`, `--sweep`, `--audit` and `--export`. Three of them take an optional addition. `--report` can be followed by `--days N`, `--update` by `--from-report`, and `--export` by `--format` with either `csv` or `table`. The flag she chooses decides which mode the skill runs, and giving no flag at all initializes the tracker from the entity table, the same as `--init`.